"Answers that point to their sources" is the second module of "Give Claude the right context", a Claude Academy course. Its two lessons both concern working with your own documents. "Show where Claude's answers about your documents come from" covers making the origin of an answer visible. "Send Claude only the documents that match a user's question" covers narrowing what goes to Claude down to the documents relevant to what the user asked.